Connected-app indicators are the sidebar signals in the Claude for Microsoft 365 add-ins that show linked sessions. They appear once cross-app mode, which lets Claude read from one app and edit in another, has been enabled and other Excel, PowerPoint, Word, or Outlook sessions are linked. Cross-app mode itself is turned on through "Let Claude work across files" in each add-in's Settings.